Two keys sit in Google Cloud KMS at a company that builds a subtitle translation tool, and the team can't agree on one. A developer suggests linking either key to their Claude Platform workspace now and swapping it next quarter.

With customer-managed encryption keys (CMEK), no swap is possible. Attaching can't be undone: the key can't be removed from the workspace or replaced, and if it is deleted, Anthropic can't recover the data it protects. The team has to settle the choice first.

Once the chosen key is added and verified, an Organization Admin attaches it in the Claude Console:

1. Select the workspace from the dropdown menu at the top of the Data retention page.
2. Choose the key under **Encryption key** and click **Save**.
3. Select the checkbox confirming that you have read the CMEK documentation, then click **Confirm**.